# Case walkthrough: three Docker Compose hosts move to a new certificate option

An operations team runs a Claude Enterprise MCP tunnel on Docker Compose. Host A is the install's first host, and hosts B and C were added from it. The team wants a different certificate option, which means replacing the install with a second one. In this case nothing calls for removing the first install early.

1. **Make room.** A tunnel allows at most three tunnel clients (pods and hosts) across its installs. With two added hosts, one has to go first, so the team removes C.
2. **Keep the installs apart.** The second install, D, gets another install name and a fresh directory, so A's files aren't overwritten. Each command for D carries D's name.
3. **Set up and test.** The team sets up D with the new option and runs the setup page's tool call test. A and B are left alone until D passes.
4. **Move B.** Host B still uses the certificate authority (CA) of the first install. Working with B's own name and directory, the team removes it and adds it again from D, which is now the first host.
5. **Remove A.** With B moved, the team removes the first install using A's own name and directory. An Owner revokes A's CA provided that nothing else uses it.
6. **Bring C back.** D has passed its test, so C is added again with D as its first host.

| Host | Before | After |
|---|---|---|
| A | First host | Removed |
| B | Added from A | Added from D |
| C | Added from A | Added from D |
| D | Not set up | First host |